**Q: My agent controls two desktops, so I listed the computer toolset twice. Rejected. Is it one toolset per request, then?**

The limit is one entry of each toolset. The Claude Messages API returns an `invalid_request_error` for two entries of the same toolset, but computer use and browser use can be declared together:

```json
[
  { "type": "computer_toolset_20260801" },
  { "type": "browser_toolset_20260801" }
]
```

Watch the names of your other tools as well. A tool named `computer` alongside `computer_toolset_20260801` gets the same error, and so does a tool named `browser` alongside `browser_toolset_20260801`. With both toolsets declared, dispatch calls on `toolset_name` plus `name`, since they share member names such as `screenshot`.